`SseException` in Java, `AnthropicSseException` in C# and `StreamError::Event` in Rust are how those Claude API SDKs (latest versions) deliver an error event, meaning an error that the API sends inside a started stream. Each SDK uses one general type for all such events. The counterparts are `APIStatusError` in Python, `APIError` in TypeScript, `APIStatusException` in PHP and `*anthropic.Error` in Go. To tell events apart, code checks `error.type`.